To have Claude ask for confirmation before public, approved, turned-down or final actions in Bolta, the marketplace listing on claude.com points to a paired setup, in which the plugin providing the checks is installed next to bolta. That instruction, worded "Install next to bolta.", belongs to the Claude plugin called "Bolta for Social Media checks", whose listing offers an "Add to Claude" link.